An accuracy of 85% on defined tasks, time savings of 50% and positive feedback from users are sample targets for judging whether an AI agent pilot at a financial institution has succeeded. They are given as examples of a broader recommendation, which is to set clear metrics that can be measured and can be reached. The recommendation is part of the pilot phase described in Anthropic's financial services guide to building autonomous AI agents.